**Minimum setup for Agent Skills over the API?**

*Short version, please: what has to be in place before my first call that uses a Skill?*

Two things. The first is credentials, either for the Claude API or for a cloud platform that offers Agent Skills. The second is the code execution tool, included in the `tools` array of your Messages API request, for example `{"type": "code_execution_20250825", "name": "code_execution"}`.

Agent Skills, which are folders of instructions, scripts, and resources that extend Claude, run in the code execution environment, so the model you call also has to support the code execution tool. Once credentials and the tool are ready, you name the Skills you want in the request's `container` parameter.